**What does `/apollo:prospect` actually do, and where does it come from?**

It is the prospect skill in the partner-built Apollo plugin for Claude Code and Cowork, whose files sit in the GitHub repository anthropics/knowledge-work-plugins. The skill is a full pipeline from ICP to leads. ICP stands for ideal customer profile: you describe, in plain English, the kind of person and company you want to sell to. The skill then works through Apollo's search and enrichment tools and hands back a ranked table of decision-maker leads, already enriched with details that include email addresses and phone numbers.